**Sideloaded manifests and store listings in Claude for M365**

Claude for M365 can be installed from a store listing or sideloaded, meaning installed from a manifest instead of a listing. Switching from a sideloaded manifest to a store listing keeps stored data intact, and so does switching from a store listing to a sideloaded manifest. Both kinds of install load from `https://pivot.claude.ai` and use the same browser storage on the device.